Pet-sitter profiles on a neighborhood marketplace get a friendly intro paragraph, generated by a TypeScript worker. The engineer wants Claude Opus 4.6 on Amazon Bedrock to handle it with requests routed through US regions, and isn't sure which npm package or option does that.

The package is `@anthropic-ai/bedrock-sdk`, whose default export `AnthropicBedrock` calls the `bedrock-runtime` endpoint. Set `awsRegion` to a region the `us.` prefix covers, and put that prefix on the model ID to get the US regional endpoint (CRIS):

```typescript
import AnthropicBedrock from "@anthropic-ai/bedrock-sdk";

const client = new AnthropicBedrock({ awsRegion: "us-west-2" });

const message = await client.messages.create({
  model: "us.anthropic.claude-opus-4-6-v1",
  max_tokens: 256,
  messages: [{ role: "user", content: "Write an intro for a sitter who loves greyhounds." }]
});
```

Install it with `npm install @anthropic-ai/bedrock-sdk@0` and pin the version. The latest SDK defaults to API version `2026-10-21`, and Bedrock can return a 400 error when models numbered 4.6 or lower receive it.